**Decision guide: effort across Claude Sonnet 4.6, Claude Sonnet 5 and Claude Sonnet 5.5**

The effort parameter, `output_config.effort` in the Messages API, trades thoroughness against token use. These three Sonnet models all default to `high` on the Claude API, yet the advice for each differs.

**Running Claude Sonnet 4.6?** Set effort explicitly, because leaving the `high` default can bring unexpected latency. Most applications should use `medium`, the best mix of speed, cost and performance, and it suits agentic coding, tool-heavy workflows and code generation. Choose `low` for high-volume or latency-sensitive chat and non-coding work, `high` for complex reasoning, and `max` for top capability with unconstrained token spending.

**Running Claude Sonnet 5?** Its `high` default, which also applies in Claude Code, fits complex reasoning, coding and agentic tasks. Move to `xhigh` for the hardest coding and agentic jobs. Drop to `medium` to save cost, with results comparable to Claude Sonnet 4.6 at `high`. The `low` level serves fast or high-volume chat and non-coding use, and `max` serves tasks that need the highest capability without token constraints.

**Upgrading to Claude Sonnet 5.5?** All five levels exist, but they are calibrated differently from those of Claude Sonnet 5 and do not produce the same amount of thinking. Test the levels again on your evals. Begin at `high` unless the workload is agentic or latency-sensitive.

**Need Claude Sonnet 5.5 to answer without thinking first?** Send `thinking: {"type": "between_tools"}` rather than `"disabled"`, and keep effort at `high` or below. At `xhigh` or `max` the request returns a 400 error, and the default adaptive thinking should be used.